**Troubleshooting: 413 `request_too_large` from the Claude API**

*Symptom.* A call to the first-party Claude API fails with HTTP status 413 and the error `request_too_large`.

*Cause.* The request is bigger than its endpoint permits. The ceiling depends on which endpoint you called:

| Endpoint | Limit |
| --- | --- |
| Messages (`POST /v1/messages`) and Token Counting (`POST /v1/messages/count_tokens`) | 128 MB |
| Message Batches API (`POST /v1/messages/batches`) | 256 MB |
| Files API (`POST /v1/files`) | 500 MB |
| Sessions, Agents, Environments (beta APIs for Claude Managed Agents) | 32 MB |

*Check 1: the endpoint.* A payload that was fine as a Messages request can be too big for Sessions, whose limit is a quarter of the Messages limit. Compare your request with the row for the endpoint actually called.

*Check 2: the platform.* The table holds for the first-party API only. If the code was moved to a cloud platform, the limits are tighter. Amazon Bedrock stops at 20 MB, and Claude Models on Google Cloud (Google managed) stops at 30 MB. Messages and Token Counting requests may reach 32 MB on Microsoft Foundry, Claude Platform on AWS, and Claude Models on Google Cloud (Anthropic managed). Each platform's own documentation has the current values.

*If you need support.* Copy the `request-id` response header, which looks like `req_018EeWyXxfu5pfWkrYcMdjWG` and identifies that one request globally, and include it in your message. Responses from Claude Platform on AWS also carry `x-amzn-requestid`, the AWS request ID, in addition to `request-id`.